# How to list a workspace's service accounts with curl

These steps call List Service Account Workspace Members, a beta organization endpoint of the Claude API that returns the service accounts belonging to one workspace.

**1. Get the right credential.** The endpoint needs an OAuth access token with the `org:admin` scope. An Admin API key will not be accepted. There are two ways to obtain a suitable token. One is to sign in with the `ant` command and ask for the scope:

```bash
ant auth login --scope org:admin
```

The other is to get the token through a workload identity federation (WIF) rule.

**2. Set two shell variables.** Put the ID of the workspace in `WORKSPACE_ID` and the OAuth access token in `ANTHROPIC_API_KEY`. The second name can mislead: although it says "API key", the value sent as the bearer token has to be the `org:admin` OAuth token from step 1.

**3. Send the request.**

```bash
curl https://api.anthropic.com/v1/organizations/workspaces/$WORKSPACE_ID/service_accounts \
    -H 'anthropic-version: 2026-10-21' \
    -H "Authorization: Bearer $ANTHROPIC_API_KEY"
```

**4. Know which headers are optional.** The `anthropic-version` header in the command takes a string, here `2026-10-21`, and is optional for this endpoint. A second optional header, `anthropic-beta`, takes an array of AnthropicBeta values; the command above leaves it out. The `Authorization` header carries the token.

The service accounts come back in the `data` array of the response, each with its `workspace_role`.